**A tested backup model, or no list at all**

Two teams can want opposite things from refusal handling on the Claude Messages API. The first has evaluated one specific model and wants it to step in when the primary model declines. The second would rather never update a list of backup models. Both want the answer to arrive from a single request. One feature covers the two cases, and it also serves callers that use raw HTTP or a language without an SDK: server-side fallback, currently in beta.